**Question:** My agent uses the text editor tool and keeps opening enormous log files. Is there a way to show only part of a file instead of all of it?

**Answer:** Yes. In the Claude API beta Messages endpoint (`POST /v1/messages`), the text editor tool version `text_editor_20250728`, whose name is `str_replace_based_edit_tool`, takes an optional number called `max_characters`. It sets the maximum number of characters displayed when a file is viewed, and its minimum value is 1. When you leave the field out, the tool defaults to displaying the full file, so you need to set a value to get a shorter view of those logs.

```json
{
  "type": "text_editor_20250728",
  "name": "str_replace_based_edit_tool",
  "max_characters": 10000
}
```

This definition limits each file view to 10,000 characters.